Three people share an approval script for Claude Code. Wen wants a change that isn't written to disk, Beatriz wants one kept with the project, and Olu wants one kept in his home folder.

Each permission update entry that a `PermissionRequest` hook returns in `updatedPermissions` has a `destination` field, set on every entry, that chooses where Claude Code saves the change:

| `destination` | Writes to |
| :- | :- |
| `session` | no settings file |
| `localSettings` | `.claude/settings.local.json` |
| `projectSettings` | `.claude/settings.json` |
| `userSettings` | `~/.claude/settings.json` |

Wen picks `session`, Beatriz picks `projectSettings`, and Olu picks `userSettings`, as in this entry:

```json
{
  "type": "addRules",
  "rules": [{ "toolName": "Bash", "ruleContent": "npm test" }],
  "behavior": "allow",
  "destination": "userSettings"
}
```

One change is never saved as `defaultMode` at any destination: the `bypassPermissions` mode.